A paralegal is looking at a long software contract review. The CFO appears beside two findings and the Deputy GC beside one, and he wonders whether that makes three people to notify or two.

The answer is two, under the stakeholder-summary skill in the commercial-legal plugin of Anthropic's claude-for-legal repository. That skill turns a completed review into a short business summary. Before producing it, Claude is told to count the escalation targets, meaning the approvers the review memo named. It looks in the routing or escalation block at the end of the review, or for per-finding "escalate to [X]" tags. It then de-duplicates by approver name, so a reviewer named for two findings counts once.

That total is later compared with the number of escalations actually routed, which shows whether any approver has been missed.